Managed Agents event deltas let a client render an agent's response text as a live preview while the model is still generating it. Requests that use them must carry the beta header `managed-agents-2026-04-01`. The feature is in beta on every model, and its status is also beta on each of the four platforms that offer it: the Claude API, Amazon Bedrock, Claude Platform on AWS, and Claude Models on Google Cloud (Anthropic managed).